**`CancelTaskResult` in the MCP Tasks Extension**

`CancelTaskResult` is the response type for `tasks/cancel`, the request with which a Model Context Protocol (MCP) client signals that it wants an asynchronous task cancelled. The Tasks Extension (SEP-2663, created 2026-04-27) defines it as an empty acknowledgement:

```typescript
type CancelTaskResult = Result; // empty acknowledgement
```

A server MUST acknowledge the request with this empty result, and its `resultType` field MUST be `"complete"`, because it is the standard result shape for `tasks/cancel`. When the `taskId` does not correspond to a known task, the server SHOULD return a JSON-RPC error.